**`GET /v1/messages/batches/{message_batch_id}/results`**

Retrieve Message Batch results is an endpoint in the Claude API beta reference. It streams the results of a Message Batch, meaning a batch of Message creation requests, as a `.jsonl` file. The method is GET, and the path consists of the batch's ID followed by `/results`:

```
GET /v1/messages/batches/{message_batch_id}/results
```